**Q: What does every slide have to pass before a strip profile from Anthropic's investment-banking plugin counts as finished?**

The fsi-strip-profile skill in the anthropics/financial-services repository has a seven-item quality checklist for all slides. No text may overflow or be cut off, fonts and colors must stay consistent throughout, and charts must render correctly. Placeholder text is ruled out, so everything shown must be actual data. Scaling has to be consistent, in either $mm or $bn and not a mix of the two. Sources must be cited. The last item asks for investment banking quality, which the checklist describes as "GS/MS/JPM standard". The first page has a separate set of checks in addition to these.